**A sign-in button inside a navigation bar**

Dropping "Sign in with Claude" into a navigation bar exposes it to whatever the site already declares for links there. A `.nav a` rule can win over the button's own styles, and the result no longer matches the colors and sizes that Claude Platform OAuth (a prerelease Beta Service) specifies for its sign-in and Linked billing buttons. The fix belongs in the site's rule: it should be written so that it skips any element carrying the `claude-button` class.